**Does binder-gauntlet expect the full specificity panel and MD on every shortlist?**

No. The binder-gauntlet skill in anthropics/life-sciences classes those as expensive checks and reserves them for leads, before the final pick. Four checks fall in that group: the full paralog/ortholog/decoy panel (A6), binding-dead mutants (A7), full-length-target refolds (A9) and any MD (A10). What the skill runs at every selection or refinement round is the cheap set, such as sequence liabilities and charge patches on the shortlist, along with an out-of-objective re-prediction and a monomer refold on the current top N designs.